# Case study: a cost router with two Claude models and two tool lists

A support agent sends easy turns to a cheaper Claude model and hard turns to a stronger one, within a single conversation. Each model has had its own `tools` list since launch. The team is adopting preserved thinking, under which a replayed `thinking` block faces a model check (can this model read it?) and then a prefix check (is the earlier conversation unchanged?).

**Running conversations.** The team does not merge the lists immediately. Because each model already has its own `tools`, the harness keeps sending each one its last version, and the same rule would cover separate `system` prompts.

**The remaining failure.** Keeping both versions does not settle the matter. Where one model reads blocks produced by the other, it runs the prefix check on them, and the setup still fails. What the team does depends on the thinking mode:

- With `adaptive` thinking, that model's requests send `prefix_mismatch_behavior` as `"drop_block"`.
- Without `adaptive` thinking, `"drop_block"` is unavailable. The team moves both models to one shared `system` and `tools` and deletes all earlier thinking once.

**A safety change arrives.** Some weeks later, the refund tool proves unsafe. Keeping the last version is no reason to leave it usable, because safety changes reach running conversations as well as new ones. The harness appends a `tool_removal` block for the tool. When the team also changes its refund instruction for safety, the new instruction arrives as an appended system message, and the stored `system` is not rewritten.